Four plain-language steps can direct Claude through a code review: analyze how the code is structured and organized, look for potential bugs or edge cases, suggest readability and maintainability improvements, and verify that project conventions are followed. No script is supplied, and Claude is trusted to pick the best route. This works for tasks with more than one valid approach, with context-dependent decisions, or with heuristics guiding the work. In an Agent Skill, text-based general direction of this kind is termed high freedom.